Denying tool calls that target files under `/etc` takes one async function in the TypeScript Claude Agent SDK. The function runs before the tool call, extracts `file_path` from the tool's input, and tests it with `filePath?.startsWith("/etc")`. On a match it returns `permissionDecision: "deny"` inside `hookSpecificOutput`, plus a top-level `systemMessage` for the user, and otherwise an empty object. Its type is `HookCallback`, its input is cast to `PreToolUseHookInput`, and it is registered under `PreToolUse` as `blockEtcWrites`:

```typescript
const blockEtcWrites: HookCallback = async (input, toolUseID, { signal }) => {
  const preInput = input as PreToolUseHookInput;
  const toolInput = preInput.tool_input as Record<string, unknown>;
  const filePath = toolInput?.file_path as string;
  if (filePath?.startsWith("/etc")) {
    return {
      systemMessage: "Remember: system directories like /etc are protected.",
      hookSpecificOutput: {
        hookEventName: preInput.hook_event_name,
        permissionDecision: "deny",
        permissionDecisionReason: "Writing to /etc is not allowed"
      }
    };
  }
  return {};
};

const options = {
  hooks: {
    PreToolUse: [{ matcher: "Write|Edit", hooks: [blockEtcWrites] }]
  }
};
```